During code review on a crossword-generator app, a new teammate sees that every request carries both a prompt and a description of the clue format. Out of curiosity, he asks which of these stays on Anthropic's side after the call ends.

The app uses structured outputs, the Claude API feature that makes Claude's response follow a JSON schema sent in `output_config.format`. Its eligibility for zero data retention (ZDR) is "qualified." The prompts are not stored, and neither are Claude's outputs. The one thing kept is the JSON schema, which is cached for up to 24 hours since it was last used. For the crossword app, the theme words and generated clues aren't stored, while the clue schema can stay cached up to a day past its latest use.

One more condition is attached: restrictions apply to Covered Models.